**`permissions.defaultMode` and dispatched sessions (Claude Code v2.1.257)**

`permissions.defaultMode` is the setting through which a directory configures its Claude Code permission mode. Starting with v2.1.257, a session dispatched from an agent view opened with `←` began in the mode that the target directory set this way. If the directory set none, the permission mode of the session the user came from applied. Before that release, the originating session's mode always won and overrode the directory's setting. Agent view is Claude Code's research-preview screen for dispatching and monitoring background sessions.